API tracing, the OpenTelemetry feature in which Claude Platform emits spans for model requests and tool use, has no model restriction. Its status is Available for the Messages API and for Managed Agents, with all models supported in each. Three platforms offer it: the Claude API, Claude Platform on AWS, and Claude Models on Google Cloud (Anthropic managed).